# Briefing: bundled Qt5 versus system Qt5 in the Zoom Video SDK for Linux

**The rule.** The Zoom SDK works with a particular set of Qt5 libraries that ship inside the SDK itself. The Qt5 dependencies guide in the partner-built Zoom plugin's video-sdk skill, found in Anthropic's knowledge-work-plugins GitHub repository, states this as a critical warning: "Do NOT install system Qt5."

**Where the bundled copy is.** The libraries arrive with the SDK download for Linux x86_64. Extracting the archive and entering its directory gives access to them.

```bash
tar -xf zoom-video-sdk-linux_x86_64.tar.xz
cd zoom-video-sdk-linux_x86_64
```

They sit in the SDK samples, under `samples/qt_libs/Qt/lib`, and one command places them in the SDK library directory.

```bash
cp -r samples/qt_libs/Qt/lib/* lib/zoom_video_sdk/
```

**How a conflict shows itself.** When system Qt5 clashes with the SDK's Qt5, the guide says this error results:

```
version `Qt_5.15' not found
```

**What to do about it.** The guide prescribes three actions. System Qt5 is taken out of the path. The developer makes sure that the SDK's own Qt5 libraries are the ones found first. Finally, RPATH, the library search path that CMake can record in the built program, is set correctly in the CMake configuration.